The Default Workspace gets no exemption when zero data retention (ZDR) access turns on. A company with Legacy ZDR gains ZDR access to the covered models by accepting the Platform Zero Data Retention terms in Anthropic's Verification Portal. From the time access is on, it applies to each workspace that lacks 30-day retention in the organization serving the company's customers ("end customers"), and the Default Workspace is one of them if it lacks that setting. The workspace for ineligible end customers must therefore exist before their requests reach these models.